Claude takes part in each stage of the software lifecycle alongside a firm's engineers, according to Anthropic's guide "The AI investment firm." The guide lists what Claude does there: it writes code together with unit tests and smoke tests, it reviews changes, and it checks those changes for security issues.